# Automatic compaction in Claude Code

Claude Code's context window holds everything Claude knows about a session: your instructions, the files it has read, its own responses, and content that never shows in the terminal. That space is finite, so Claude Code manages it through compaction, which replaces the conversation with a structured summary.

Compaction does not have to be requested. As a session approaches its auto-compact window, the level of fullness at which the automatic pass is set to run, Claude Code summarizes the history on its own. A long conversation therefore continues instead of ending the session. The automatic pass works the same way as typing `/compact` yourself: the history becomes a summary, and most startup content, such as the project-root CLAUDE.md and auto memory, reloads from disk.

Fullness is not the only trigger. Claude Code can also compact a conversation that you leave idle, a behavior known as idle compaction.

No single token count marks the automatic trigger for every session. The point depends on your model and your configuration, and the default auto-compact thresholds differ from model to model. Two sessions on different models can compact at different sizes.

You can move the trigger yourself with the `/autocompact` command, which takes a token count:

```
/autocompact 500k
```

That value sets how full the context window gets before the automatic pass runs. A lower count makes Claude Code compact earlier, and a higher count makes it compact later.